When updating older Claude SDK code that caches prompts, remove the beta part of the call path. In Python that means replacing `client.beta.prompt_caching.messages.create(**params)`, and in TypeScript it means replacing `client.beta.promptCaching.messages.create(...)`. Prompt caching is available on `client.messages`, so both languages arrive at the same regular method.

```python
client.messages.create(**params)
```

```typescript
client.messages.create(/* ... */);
```